**Q: Archived the linked workspace an hour ago, and the API still rejects my delete on the EFS customer's user profile. Bug?**

Probably not. If a bucket was attached to that workspace, the Claude API refuses to delete the user profile until 3 hours have passed after archiving, so you have about two hours left.

Check the other condition while you wait. The API also refuses the delete while any workspace linked to the user profile is still unarchived, so an Enterprise Frontier Safeguards (EFS) customer with several linked workspaces needs all of them archived. Archive each one by following the steps for an attached user profile, and download or delete its files and message batch results beforehand, because archiving is irreversible and blocks both actions.